`anthropic-version` is the request header that selects the Claude API version. The point at which the Claude API Java SDK adds its default value moved in the release for API version `2026-10-21`. The client now adds it before interceptors run, so an interceptor sees it on the request. In v2 the backend added it after them. An interceptor that sets a version of its own needs `replaceHeaders`, since `putHeader` now adds a second value.